**Q: I have a separate LlamaIndex index for each of two company filings. How does a comparison question get answered when it covers both?**

LlamaIndex's `SubQuestionQueryEngine` (Python) splits the question into simpler ones and sends each to a tool, meaning a named query engine over one document. The Claude Cookbook notebook "SubQuestionQueryEngine" (published March 1, 2024) defines two tools, `uber_10k` and `lyft_10k`, over Uber's and Lyft's 2021 10-K filings, and runs:

```python
response = await sub_question_query_engine.aquery("Compare the investments made by Uber and Lyft")
```

The engine generated four sub-questions, two per company: what investments it made in 2021 and the total amount it invested. Each was answered separately. The log prefixes every sub-answer with the tool that produced it, either `[uber_10k] A:` or `[lyft_10k] A:`, so you can trace an answer back to its filing.